**Which Microsoft permissions let Claude post in Teams? Can I pull them?**

Claude's Microsoft 365 connector needs three permissions to start chats and send messages in Teams: `ChatMessage.Send`, `ChannelMessage.Send`, and `Chat.Create`. A Microsoft Entra administrator can revoke them, just like any other permission your tenant approved, from the **Admin consent** tab on the **Permissions** page of **M365 MCP Server for Claude** under **Enterprise applications**. People listed on the **User consent** tab keep their own grants until you remove those with Microsoft Graph or PowerShell. A tool that needs a revoked permission can fail with an error, so on Team and Enterprise plans also set it to **Blocked** in Claude.